**Q:** Automatic memory copy vs. **Add to memory** in the Claude Desktop migration to Claude Enterprise: same thing?

**A:** No, they're separate. The automatic copy runs only where Anthropic has turned on memory migration for your organization and `importThirdPartyHistoryIntoOrgUUID` is deployed. It copies notes word for word from Claude (third-party), the app on your cloud provider, into Claude Enterprise on the same computer, without asking you. **Add to memory**, in **Settings > Privacy > Import**, is a step you take yourself. It saves notes to your Claude account, and Claude writes them in its own words instead of copying the text exactly.